Naomi, a legal assistant, has two similar contract templates in her folder. After handing Claude a batch of supplier agreements, she wants to see which template it is using without waiting until everything is finished.

The progress panel in Cowork, a workspace in Claude, gives her that view. It displays which files Claude is reading and what Claude is doing at each step of the task. Naomi can glance at it as the batch runs. If something looks off, such as Claude reading the older of her two templates, she doesn't have to let the run complete and fix the results afterward: Cowork lets her steer the work while it is in progress, so she can point Claude to the right file.